The NightVision plugin in the Claude plugin marketplace provides four core skills for working with NightVision, a DAST (Dynamic Application Security Testing) and API Discovery platform. They are Scan Configuration, Scan Triage, API Discovery and CI/CD Integration. Each skill can be invoked directly with its own command:

```
/scan-configuration
/scan-triage
/api-discovery
/ci-cd-integration
```